**What a Python MCP client imports to read resources**

Reading a resource from a Model Context Protocol (MCP) server in Python involves two jobs that depend on imports. The URI string has to be handled as the proper type when it is passed to the session, as in `AnyUrl(uri)`, and JSON responses have to be parsed, as in `json.loads(resource.text)`. The first job is done by `AnyUrl` from `pydantic` and the second by the `json` module, so a client implementing `read_resource` includes both lines:

```python
import json
from pydantic import AnyUrl
```